`error.details.error_code` is the response body field that holds an endpoint-specific error code when a call to the Claude API's beta Create Federation Rule endpoint (`POST /v1/organizations/federation_rules`) fails. One value it can take is `sandbox_egress_restricted`, sent with HTTP status 403. With all other fields omitted, the nesting looks like this:

```json
{"error": {"details": {"error_code": "sandbox_egress_restricted"}}}
```

Besides such codes, Create Federation Rule can return the general HTTP errors, as any method of the API can.